**Migration memo: keeping customer attribution after a move to Vertex AI**

Our platform is shifting its Claude traffic from the Claude API to Vertex AI. Today each end customer has a user profile, a registration whose `uprof_` ID travels with that customer's requests so that a safety enforcement action can fall on one customer rather than on our whole organization. This memo covers what the move means for that arrangement.

**Registration cannot move with the traffic.** Vertex AI has no `/v1/user_profiles` endpoints, and the same gap exists on Amazon Bedrock and Microsoft Foundry. Requests on those platforms can still carry a profile ID, provided that the profile was created in another organization and the cloud account was linked to that organization first.

**Two homes are open to us.** Profiles for Vertex AI traffic can be created in a Claude API organization or in an organization on Claude Platform on AWS. The second choice is offered for Vertex AI and Bedrock. It would not cover a later expansion to Foundry, where profiles are created in a Claude API organization and only deployments hosted on Anthropic qualify. We already hold a Claude API organization, so onboarding keeps calling it.

**Order of work.** Link our Google Cloud project to the organization that holds the profiles. Only after that link exists should Vertex AI requests start sending profile IDs.

**What testing won't show.** On Vertex AI, a successful response doesn't confirm that the ID matches a profile, and Bedrock shares this pitfall. A smoke test that merely gets an answer back proves nothing about the ID. The cutover checklist therefore needs its own line confirming that each ID we send is the one stored when the profile was created.

The linking steps are at `https://platform.claude.com/docs/en/manage-claude/user-profiles/platforms.md`.